`exhausted` is a `retry_status` type on `session.error` events in Claude Managed Agents (beta). In a session with async tools, when such an error occurs because the thread isn't allowed to run, or isn't allowed to use its model, it isn't treated as a stop. The server ends that thread's scripts and closes their calls, including calls that wait on you. That differs from most stops, which leave the agent's scripts open.